**Q: Our study has two primary endpoints plus some secondary ones that we want to test formally. How does Anthropic's clinical-trial-protocol skill handle the hypotheses for that?**

For multiple primary endpoints, the clinical-trial-protocol skill in the anthropics/healthcare repository directs the protocol to state hypotheses for each endpoint and to specify a multiplicity adjustment. Your two primary endpoints would each get their own hypotheses in Section 9.1 (Statistical Hypotheses). Key secondary endpoints are covered there if formal testing is planned. In that case the protocol states their hypotheses and specifies whether testing them is conditional on the primary endpoint reaching significance.